To run its trip-itinerary agent in the US for some jobs and anywhere for others, a motorhome rental company keeps two nearly identical agent definitions in Claude Managed Agents. Every edit has to be made twice.

One definition is enough. Managed Agents pins geography at the agent level: `inference_geo` in the agent's model configuration fixes the geography that serves model requests for sessions running that agent. A per-session override is possible at session creation. The values are `"us"` for US-based infrastructure only and `"global"` for any available geography, on Claude 4.6 and later models.

The company can pin the agent to the value most jobs need and override it when creating the other sessions. An agent left without a pin follows the workspace's default inference geo on each request, so its location tracks that workspace setting.